For the third time this week, Grace has moved a new API route that Claude Code put in the wrong folder. Each time she sighs, fixes it by hand and carries on, and nothing prevents the next repeat.

A better response is to treat the mistake as a bug report against CLAUDE.md, the guidance file Claude loads at launch. Grace does not even need to write the rule herself. After explaining that new API routes go in src/api/handlers, one per file, she can tell Claude directly:

```
add that to the CLAUDE.md file
```

Claude writes the rule for her, and the file improves each time something goes wrong. Because a longer CLAUDE.md is followed less reliably, she also keeps the file tight and makes sure each added rule is specific and checkable.